For now, the team behind a board-game rules assistant will use its bucket for only one kind of data. The developer expects to redeploy if they later keep transcripts or review files there too.

No redeploy is needed. Every Amazon S3 CloudFormation stack for Enterprise Frontier Safeguards (EFS) on Claude Platform contains all seven IAM roles, whether or not they are used, so a later choice about what the bucket holds requires no stack update. Anthropic assumes these roles to:

- write, read, maintain, purge and verify retained data;
- write and delete transcripts;
- write and delete review cases, summaries and notices;
- read cases and the customer's responses.

Responses are the files that the team itself writes under `review-responses/`. None of the seven roles can write, change or delete them. Idle roles should be left in place, because the roles and their policies must not be edited after deployment.